The fall leg of the Claude SMB Tour was announced by Anthropic together with a new release of Claude for Small Business. Anthropic said the tour would return with free workshops in 10 US cities. It also said that more than 150 organizations it had trained as Approved Claude SMB Trainers would run over 750 workshops in their own communities, and that 14 integration partners were hosting free webinars about their connectors.